`runRenderingContext()`, `expandApp({ action })` and `showNotification()` are Zoom Apps SDK methods that affect what appears in the Zoom client. The zoom-apps-sdk skill of the partner-built Zoom plugin describes them this way: `runRenderingContext()` starts the Layers API, used for immersive video layouts and camera overlays, in immersive or camera mode; `expandApp({ action })` expands or collapses the app panel; `showNotification()` shows a notification in Zoom.

```javascript
// Start immersive mode - replaces gallery view
await zoomSdk.runRenderingContext({ view: 'immersive' });
```